To find out how many Claude API credits an organization has left, or how its credits have been used, look in the Claude Console. An organization that is invoiced monthly, and so pays after usage rather than before, has a different question: what has it been charged so far in the current billing period? Both kinds of answers are found at platform.claude.com/spending/billing, the Console's Billing page.